The project board at a veterinary-scheduling software company has one ticket per clinic chain: "Find them in Anthropic's file." The developer closes each ticket as soon as the name turns up.

Those tickets cover a third of the job. On Claude Platform, offering zero data retention (ZDR) to an end customer (a company that the vendor serves under a direct agreement) found on Anthropic's eligibility list takes three steps, all done by the vendor:

1. Match the end customer against the list, recording the list version's ID, which starts with `elst_`.
2. Mark the end customer as eligible, which requires that ID.
3. Separate their traffic from the traffic of end customers who aren't eligible, for the models that the vendor's terms cover.

A match alone leaves ZDR off. The clinic chains don't have to do anything, so no ticket needs to wait on them.